**Q: I heard Claude's Slides feature is still a beta you need a paid plan for. Is that right?**

No, that is out of date. In a post titled "Build live dashboards and animate explainers with Claude," Anthropic announced that Docs, Slides, and Design were out of beta and available on every Claude plan, including Free. The products that the post described as being in beta were two others, Claude Dashboards and Claude Motion, which match the live dashboards and animated explainers of its title. The statement about every plan, Free included, was made about Docs, Slides, and Design.